A developer who noticed different results from a Claude Managed Agents agent on a certain day may want to match that day to an update. Doing so takes two values for every entry in the agent's version list: which version it is and when it was updated. In the Java SDK (beta), with `version` as the loop variable over `client.beta().agents().versions().list(agent.id()).autoPager()`, the time comes from `updatedAt()` and the identifier from `version()`.

```java
System.out.println("Version " + version.version() + ": " + version.updatedAt());
```